**`AWS_PROFILE` in a Claude Code settings file**

`AWS_PROFILE` and similar environment variables can go in a Claude Code settings file when you use Amazon Bedrock. Placing them there keeps them from leaking to other processes. Variables belong in the `env` block of the file, as in this example, which makes `myprofile` the active AWS profile for Claude Code:

```json
{
  "env": {
    "AWS_PROFILE": "myprofile"
  }
}
```